**With async tools, at what point does a link returned by my own tool become fetchable?**

After two steps, in order. In a Claude Managed Agents (beta) session with async tools, Claude calls custom tools from scripts and not directly, so a URL in the result does not count for `web_fetch` right away. First, Claude reads that the script has ended. Then, Claude writes the whole URL in a message or in a later script. From that point the URL can count as if it came from an accepted source, unless the tool result is marked `is_error: true`.

This applies even when the tool only repeats input that a script built, so keep `allowed_domains` set on `web_fetch` to limit which sites such URLs can reach.